**Is there a per-conversation number for how much reasoning we actually lost to history edits on the Claude API?**

Yes: `distinct_dropped_blocks` in the summary from `drop_block_probe.py`, the script that replays captured requests against the preserved-thinking check on models such as Claude Fable 5.2 and Claude Mythos 5.1. It counts the turns of reasoning the conversation lost, with repeat failures of the same block removed. The same per-conversation summary gives `first_break_turn` and the patterns seen. A `drop_block` replay, one conversation per file, looks like this:

```text
python3 shared/preserved-thinking-migration/drop_block_probe.py captures/ --yes --json probe.json
```

Nothing is sent without `--yes`, and every request in this replay is billed, so estimate the cost and get approval first.